`$client->beta->messages->toolRunner()` creates the beta tool runner in the Claude PHP SDK, the helper that runs tools and manages conversation state automatically. It is called with named arguments for the token limit, the messages, the model and the tools.

```php
$client = new Client();
$runner = $client->beta->messages->toolRunner(
    maxTokens: 1024,
    messages: [
        ['role' => 'user', 'content' => 'Search for information about the climate of San Francisco.'],
    ],
    model: Model::CLAUDE_OPUS_5_6,
    tools: [$searchDocuments],
);

foreach ($runner as $message) {
    // read $message->content
}
```

`$searchDocuments` is a tool defined earlier by the application. Iterating the runner with `foreach` yields its messages.